A value of `9` requests audio and transcript together from Zoom Realtime Media Streams (RTMS), because `1 | 8` joins Audio (1) and Transcript (8) by bitwise OR. Video is 2, Chat is 16, and 32 stands for all media types. Screen Share has its own value, 4, and is not part of video. The zoom-rtms skill, from the partner-built Zoom plugin in anthropics/knowledge-work-plugins, calls this scheme the media type bitmask.

```javascript
media_type: 9  // AUDIO(1) | TRANSCRIPT(8)
```